Error code 0 in the Zoom Video SDK often means success. This note appears in the Video SDK troubleshooting reference of the Zoom plugin, a partner-built Claude plugin, directly below its table of errors for failed session joins. Because the note says "often" rather than always, it also tells developers to check the SDK enum values, the named constants behind the SDK's codes.